A Monday-morning marketing readout is Anthropic's example of a report that Claude can assemble on a schedule. The sample prompt draws on Amplitude and on a tracker in Drive, compares everything to the week before, flags anything that moved more than 10% and saves the result to Marketing/Weekly in Drive. More generally, a report set up once can arrive daily, weekly or monthly, with Claude gathering figures, comparing them to the prior period and building the deck. The product that does this is Claude Cowork.